Each request in a Claude API message batch describes its own call, naming a model such as `claude-opus-5-6`, a token limit such as 1024, and the messages to send. PHP code that builds requests in a loop therefore sets `model`, `maxTokens` and `messages` once per request. The Claude PHP SDK expects all three inside an array placed next to the request's ID key, under the name `params`.

```php
$requests = [];
foreach ($conversations as $id => $messages) {  // keys such as 'req-1'
    $requests[] = [
        'customID' => $id,
        'params' => ['model' => 'claude-opus-5-6', 'maxTokens' => 1024, 'messages' => $messages],
    ];
}
$batch = $client->messages->batches->create(requests: $requests);
```